**Pins and groups that show up after an update**

Sidebar pins for projects and custom session groups may appear on the first launch of Claude Desktop 5.1231.0 or later. This is the app catching up on an automatic copy of earlier third-party sessions that ran before version 5.11492.0 in third-party (3P) mode. More arrives only while the automatic copy remains on: previous versions of live artifacts, and, for people who had no earlier sessions, their projects, scheduled tasks, and instructions.